A bike rental desk has an assistant that announces it will check a record, then stops without answering. The program sends one request and never returns the lookup's result.

A Claude API agent with thinking needs a loop. In this Python SDK version, `client` is `anthropic.Anthropic()`, `get_record` defines a tool taking an `id`, `RECORDS` is a dictionary of records, and `messages` holds the question:

```python
while True:
    response = client.messages.create(
        model="claude-opus-5-6",
        max_tokens=16000,
        thinking={"type": "adaptive", "display": "summarized"},
        tools=[get_record],
        messages=messages,
    )
    messages.append({"role": "assistant", "content": response.content})
    if response.stop_reason != "tool_use":
        break
    results = [
        {
            "type": "tool_result",
            "tool_use_id": block.id,
            "content": RECORDS.get(str(block.input["id"]), "Not found"),
        }
        for block in response.content
        if block.type == "tool_use"
    ]
    messages.append({"role": "user", "content": results})
```

The response is stored whole before any result, so its thinking blocks return unchanged. Any stop reason other than `tool_use` ends the loop. Otherwise a single user message carries one `tool_result` per call, matched by ID, and the loop repeats.